# Decision guide: built-in browser or Claude in Chrome for Claude Cowork?

Claude Cowork can reach the web through two browsers. The built-in browser is Claude's own browser in the side panel of the Claude Desktop app, rolling out gradually on macOS, Windows and Linux (beta) for Pro, Max and Team plans, and for Enterprise plans where an owner has enabled it. Claude in Chrome is an extension that lets Claude work inside your own Chrome browser. Their browsing capabilities are the same, so the choice turns on other questions.

**Where is the work?** For a page in front of you, pick Claude in Chrome, which acts on that page with the accounts you're already signed in to. To hand off the web part of a task and keep working, pick the built-in browser, which needs nothing installed and leaves your tabs and logins alone.

**Which browser do you use daily?** The built-in browser works regardless of the answer, because it doesn't rely on your browser.

**Will you start tasks from web or mobile?** With the built-in browser preferred, those tasks use the browser in your desktop app as long as the app is open and online. With Claude in Chrome preferred, they use the extension directly; the session must be connected to a desktop, but the Claude Desktop app doesn't have to be open.

**What happens if you choose nothing?** Existing Claude in Chrome users keep it as their default for Cowork web tasks. People without the extension, or new to browser use in Cowork, get the built-in browser once it's available to them.

To record your choice, open Claude Desktop, go to **Settings > Cowork**, and under **Preferred browser** select "Built-in browser" or "Chrome (Claude in Chrome)". Claude follows that setting unless you ask it to use the other browser.